# Briefing: What Twinkle Hub Says About Data Quality

**Subject.** Twinkle Hub is a Claude marketplace plugin for government and parliamentary open data. The commitments below are the claims made in its listing.

**Starting point.** The listing says public records are spread over hundreds of agencies, come in inconsistent formats, and are often available only as bulk downloads. Twinkle Hub fetches, normalises and indexes them behind one consistent interface. It makes three kinds of commitments about the data it serves.

**Provenance.** Each response states the source of the data and the licence attached to it. Content that Twinkle Hub produces itself carries a label and is never presented as an official record.

**Coverage.** Results report the span of dates that the service really holds. A query with no matches is described as having found nothing within the collected range, so that a user does not read a gap in the collection as proof that an event never occurred.

**Freshness.** Data is refreshed daily, and the refresh runs behind automated quality gates, which are checks on incoming data. An upstream source is an origin from which Twinkle Hub draws records. The listing names three conditions that trip the gates:

1. An upstream source breaks.
2. It returns an implausible row count.
3. It changes structure.

In any of these cases, the listing says, "the pipeline stops rather than publish bad data."